`client.messages.create`, the regular method of the Anthropic Python SDK, is all it takes to send a mid-conversation system message, meaning a `{"role": "system", ...}` entry appended to `messages`. The Claude API requires no beta header for this feature. The model does have to support it; one that doesn't answers with a 400 error.

```python
response = client.messages.create(
    model=MODEL_ID,  # must support mid-conversation system messages
    max_tokens=16000,
    messages=[
        {"role": "user", "content": user_message},
        {"role": "system", "content": "Terse mode enabled - keep responses under 40 words."},
    ],
)
```